**Credential cleanup** ends a Claude Enterprise MCP tunnel domain or ID correction, and its five steps run in this order:

1. Revoke the setup tokens that you got for the correct tunnel.
2. Compare certificate authority (CA) fingerprints.
3. Revoke credentials on the wrong tunnel.
4. Delete the old Helm Secret if you replaced it.
5. Restore your Argo CD settings.

Step 1 is never skipped. Steps 2 and 3 apply only when another tunnel, called the wrong tunnel, is involved.